# Troubleshooting: 400 errors from tool configuration on Claude Sonnet 5.6

These entries cover Messages API requests that worked on an earlier model and fail after the model ID changes to `claude-sonnet-5-6`.

**An MCP connector request is rejected because of a server name.** Claude Sonnet 5.6 refuses names that are empty, that are too long, or that include an unsupported character. The colon in `localhost:8080` is one such character. Read the error message, because it states the limits. A short name built from ASCII letters, digits, hyphens and underscores, like `example-mcp`, can stay. If you are unsure about other names, list those servers in a request to Claude Sonnet 5.6 and see whether it is accepted.

To repair the name, change it in two places, `mcp_servers` and `tools`. A conversation already under way needs more: update `server_name` in every `mcp_tool_use` block that you send back. This rewrites earlier turns, so send the `thinking-binding-controls-2026-08-01` beta header and set `prefix_mismatch_behavior` to `"drop_block"` under `thinking.block_binding` for the rest of that conversation.

**An advisor tool request is rejected.** The advisor tool is in beta, and Claude Sonnet 5.6 takes advice only from Claude Mythos 5.2, 5.1 or 5, Claude Fable 5.2, 5.1 or 5, Claude Opus 5.6, 5.5 or 5, or Claude Sonnet 5.6 itself. Claude Sonnet 5.5 and Claude Opus 4.8 are examples of advisors that trigger the error. Choose a listed model.

**A computer use request still fails after adopting the toolset.** Look for the `fine-grained-tool-streaming-2025-05-14` beta header, which is an error in combination with `computer_toolset_20260801`. Drop it, then set `eager_input_streaming: true` on the user-defined tools that need the behavior.